**An existing capacity commitment and the new model**

Whenever a big concert goes on sale, a ticketing company's chat assistant faces a rush of buyers. The company made a capacity commitment for its Claude Sonnet 4.5 traffic with those days in mind, and the operations lead expects the arrangement to follow the assistant to Claude Sonnet 5.6.

The commitment in question is for Priority Tier, and Claude Sonnet 5.6 doesn't support Priority Tier. A migration test can miss this, because it is a change that affects an application even when each request succeeds.

Anyone holding a Priority Tier commitment who migrates from Claude Sonnet 4.6, Claude Sonnet 4.5, Claude Sonnet 4 or Claude Haiku 4.5 should plan capacity without it. For the ticketing company, that means sizing the next on-sale day as though the commitment contributes nothing to Claude Sonnet 5.6 traffic.